**Our wrapper has always stashed stdin on fd 4. Only fd 3 belongs to the runner, so that's still fine after upgrading?**

Not on newer runners. In Claude Code self-hosted environments (public beta, Team and Enterprise plans), runners on Claude Code v2.1.309 or later reserve file descriptors 4 and 5 for the child, the Claude Code process your wrapper script launches. The wrapper must not close or reuse either one. Move the saved stdin to a descriptor from 6 to 9, for example with `exec 9<&0`. Earlier versions leave that range free as well, so the change suits runners on both sides of v2.1.309. Descriptor 3 remains off limits because it carries the child's activity signals to the runner.